**Can I get CAIS alternative investment data into Claude somehow?**

Yes, through CAISey, which has a listing in Anthropic's Claude marketplace at claude.com/marketplace/plugins/caisey. The listing includes an "Add to Claude" option for adding it. CAISey gives users of the CAIS platform access to the alternative investment products data made available on that platform. Two limits are built into that description: the people it serves are CAIS platform users, and the data it reaches is the product data that the CAIS platform makes available.